**`permission_prompt` (Notification type)**

`permission_prompt` is a matcher value for Claude Code's `Notification` hook event. It fires when Claude needs you to approve a tool use or a sandboxed command's network request; in terminal sessions the network request case requires Claude Code v2.1.246 or later. In a terminal it fires once you haven't typed for about six seconds. The timer starts when the prompt appears, and each keystroke defers it. For a hook that runs the moment Claude asks for permission to use a tool, use the `PermissionRequest` event instead.